**Q: I assumed I'd have to download every agreement from our document system and upload it to Claude by hand. Is there a way around that?**

Yes, through connectors. A connector gives Claude access to a tool your legal team already uses, such as your document system. Once it's connected, Claude can find and read the agreements it needs, so nobody has to download and upload them first. When you set this up, start with the document system, then connect the place where your signed agreements are stored. For example, a team might add Microsoft 365 or iManage first for its documents, and then add Ironclad for signed agreements.